After an update, Tomasz, who writes onboarding notes for a small game studio, opened Claude Code in JetBrains and found a permission mode name he did not recognize. His notes told new hires to use "default," and the team's settings files said the same. He worried that both were now wrong.

Only the label had changed. Claude Code 2.1.200 renamed the "default" permission mode to "Manual" across the CLI, `--help`, VS Code and JetBrains. The old value `default` is still accepted, so the studio's settings can keep it, and the new spelling works alongside it. On the command line it is:

```bash
claude --permission-mode manual
```

In settings, the accepted entry is:

```json
"defaultMode": "manual"
```

Tomasz can update his notes to say "Manual" so they match what new hires see on screen.